The MindMeister MCP server, which connects a MindMeister mind map workspace to an AI assistant, exposes eight tools with the `mm_maps_` prefix for working with maps, plus a separate tool called `mm_changes_apply`:

```
mm_maps_create
mm_maps_create_from_template
mm_maps_delete
mm_maps_duplicate
mm_maps_export
mm_maps_get
mm_maps_list
mm_maps_move
mm_changes_apply
```

All nine appear in the tool list of MindMeister's Claude marketplace plugin.